**`verifyWebhookSignature`**

`verifyWebhookSignature(body, signature, timestamp)` checks a Zoom webhook's signature in the RTMS (Real-Time Media Streams) bot example of the Zoom plugin, a partner-built Claude plugin in anthropics/knowledge-work-plugins. It joins `v0`, the timestamp and the JSON-stringified body with colons, computes an HMAC-SHA256 hex digest keyed with the webhook secret token, adds the prefix `v0=`, and compares the result with the received signature through `crypto.timingSafeEqual`.

```javascript
function verifyWebhookSignature(body, signature, timestamp) {
    const message = `v0:${timestamp}:${JSON.stringify(body)}`;
    const hmac = crypto.createHmac('sha256', WEBHOOK_SECRET_TOKEN);
    const computed = 'v0=' + hmac.update(message).digest('hex');
    return crypto.timingSafeEqual(
        Buffer.from(signature),
        Buffer.from(computed)
    );
}
```